**Q: I'm new to this. After the Prior Authorization Review skill finishes assessing a request, where do the results get saved, and what's in there?**

Step 8 of the Intake & Assessment subskill, part of the skill in the anthropics/healthcare repository, writes one consolidated file called the assessment waypoint to `waypoints/assessment.json`. Three fields sit at the top: `request_id`, `created` (an ISO datetime) and `status`, which is set to "assessment_complete". Five sections follow:

- `request`, holding the member, service and provider
- `clinical`, holding extracted data such as the chief complaint and key findings
- `policy`, describing the matched coverage policy
- `criteria_evaluation`, with results for each policy criterion
- `recommendation`, holding the proposed decision and its rationale